**Briefing: what a section synthesis must contain in Clinical Trial Forecast**

*Subject.* The Clinical Trial Forecast skill, published in Anthropic's GitHub repository anthropics/life-sciences, returns a probability of success for a registered trial, a cited report and the simulation model behind the number. One of its prompts, `clinical-trial-forecast/prompts/integrator.md`, assigns an agent to maintain the evolving synthesis for one section of a report. The prompt is a template, with slots such as `{{report_kind}}`, `{{indication}}`, `{{goal}}`, `{{section_title}}` and `{{section_question}}`.

*The document produced.* The agent rewrites `knowledge/{{section}}.md` so that it is complete, well cited and able to stand alone. The length rule is "<= 1500 words + tables", so tables come on top of the word limit.

*Required content.* Four things have to be covered:

- the current belief about the question,
- the numbers supporting that belief,
- the points on which sources disagree,
- whatever is still open.

*Precision.* Supporting statistics must appear exactly as given. The prompt names n/N, means, SDs (standard deviations) and CIs (confidence intervals). Inventing facts is forbidden.

*Model inputs.* An extra requirement applies where a report section feeds a quantitative model. That synthesis ends with a table headed "Quantities for the model", laid out with these columns:

| Quantity | Best estimate | Plausible range | Basis/citations | Confidence |
|---|---|---|---|---|

Each entry thus pairs an estimate with a range, the evidence it rests on and a statement of confidence.